Diego administers the Claude apps gateway at a logistics firm whose monitoring lives in Google Cloud. To get the gateway's telemetry there, he had planned to run a small relay service of his own between the two, with separate credentials to maintain.

A direct route arrived with Claude Code 2.1.284 (September 28, 2026). The gateway's `telemetry.forward_to` destinations, the places it sends telemetry, gained a Google authentication option. Diego adds this to the destination:

```
auth: { google: {} }
```

With that setting, telemetry can be exported straight to Google Cloud's OTLP endpoint, and the gateway authenticates with its own Google Cloud credentials. The inner braces stay empty as shown. Because the export goes directly to Google Cloud, Diego can leave the relay out of his plan.